**Scope nesting in a hooks module**

The hooks module is a Claude Code mod's entry point, an ES module such as `hooks/register.js` that exports `register(on, options)`. In one file of a hooks module, scopes may be nested inside one another up to 2,000 deep. Functions, blocks, and loops are examples of scopes. The limit concerns nesting depth, measured within a single file.